A configuration file that maps each deployment target to a model string needs just one special entry for Claude Sonnet 4.6. Requests sent to Amazon Bedrock's `bedrock-runtime` endpoint, using InvokeModel or Converse, must carry the Bedrock-style ID `global.anthropic.claude-sonnet-4-6`. Every other target can share a single value: Microsoft Foundry, Claude Platform on AWS, the Google managed and Anthropic managed versions of Claude Models on Google Cloud, and the Claude API itself all use `claude-sonnet-4-6`.